A freelance developer named Tomás asks his lawyer a question before sending an improvement to Anthropic's claude-tag-plugins project on GitHub: by submitting the code, is he promising that it works for whatever someone uses it for?

His lawyer points to Section 6 ("Support and Warranties") of the project's Individual Contributor License Agreement v2.2, found in CLA.md. Contributors provide their Contributions, meaning the original work they intentionally submit to Anthropic, PBC for its products, on an "AS IS" basis. They give no warranties or conditions of any kind, either express or implied. The section names four, without limiting itself to them: title, non-infringement, merchantability, and fitness for a particular purpose.

She also flags the two exceptions. The disclaimer holds "unless required by applicable law or agreed to in writing." If no applicable law requires a warranty and Tomás agrees to none in writing, his code goes in without one.